Telling the agent what to build, where it runs and under which role takes six mandatory, non-secret settings in Anthropic's archived re:Invent 2025 Long-Horizon Coding Agent Demo. The project to build goes in `PROJECT_NAME` (`canopy`), and the branch holding the harness code, meaning the system that runs the agent, goes in `BASE_BRANCH` (`main`). Using the Bedrock endpoint requires `CLAUDE_CODE_USE_BEDROCK` set to `1`, with `AWS_REGION` at `us-east-1`. The AWS Bedrock AgentCore runtime is identified by `AGENT_RUNTIME_ID`, and the container's IAM role by `EXECUTION_ROLE_ARN`. The code is in anthropics/riv2025-long-horizon-coding-agent-demo.